**Lecture notes: why Claude Opus 4.8 may reason when it could call a tool**

**Setting.** A developer on the Claude API gives the model tools, such as web search, and the model chooses between calling one and working the answer out by reasoning.

**1. The default tendency.** Claude Opus 4.8 tends to pick reasoning over tool calls. In most cases this yields better results, so a low call count is not by itself a defect. Intervention makes sense in scenarios where more tool use is actually wanted.

**2. The first lever is effort.** The effort parameter tunes intelligence against token spend, with higher levels costing more tokens and time. Increasing it is a useful way to get more tool usage from Claude Opus 4.8, and knowledge work benefits especially. In agentic search and in coding, the `high` and `xhigh` levels show substantially more tool usage.

**3. The second lever is the prompt.** Explicit instructions about when to use a tool and how to use it properly also raise usage. A clear account of why and how to search is the fix when web search tools go unused.

**Example for discussion.** A travel-planning agent runs at `medium` effort and often answers questions about museum opening hours without searching. One option is to try `high` or `xhigh`. Another, usable alongside it, is prompt text written for this app:

```text
Opening hours change by season, so use web search whenever a user asks about them. Search for the venue's name and city, and base your answer on what you find.
```

The instruction gives a reason, a trigger and a method.